**Will a self-hosted Claude Managed Agents server figure out its own web address for the links in alert emails, or do I have to tell it?**

You have to tell it. The link in a risk detection alert comes from `console.url` (environment variable `CMA_CONSOLE__URL`), which has no default, so alerts carry no link while it's unset. Give it the address that people use to open the console on your server:

```yaml
console:
  url: https://cma.example.com
```

The value must use `https` and can't have a path. Plain `http` works only when the host is `localhost` or a loopback address. If your settings file already contains a `console` section, add `url` there, because a file with two `console` sections stops the server from starting.